Before a client call, an institutional salesperson asks analyst Oluwaseun what a shipping company would be worth if things go badly, as expected, or well. He wants all three outcomes in one small exhibit. The report template of the initiating-coverage skill, in the equity-research plugin of Anthropic's anthropics/financial-services GitHub repository, includes one under DCF (discounted cash flow) Analysis, after the key assumptions and the sensitivity heat map.

This scenario analysis table has a row each for the Bear (pessimistic), Base (central) and Bull (optimistic) cases. Every row gives three figures: enterprise value and equity value in billions of dollars, and price per share.

```
Scenario      Enterprise Value    Equity Value    Price/Share
Bear Case     $XXbn              $XXbn           $XX
Base Case     $XXbn              $XXbn           $XX
Bull Case     $XXbn              $XXbn           $XX
```